Prompt caching is requested on every model call that Claude for Excel, PowerPoint, Word or Outlook makes. Whether the cache figures show up in your OpenTelemetry collector (a Claude Enterprise or direct-provider capability) depends on the provider: the add-in copies them from the provider's response and leaves them off the span when the response lacks them. A missing value therefore does not mean that caching went unrequested. When the figures are present, they sit on the `agent.stream` span of the call, with tokens written to the cache under `cache_creation_tokens` and tokens served from it under `cache_read_tokens`.